Who picks the setup that a Claude API workload finally runs on? The user does, and the pick may be a model, effort and thinking configuration that is neither of the two offered. To support that decision, the report does more than list the fastest option at today's cost or less and the fastest within the cost limit: it favors one of them and explains what would tip the choice the other way. In a measured latency search, that favored option with its conditions is the recommendation.